Most turns in an interactive session may be simple enough for Claude Sonnet 5.5 at `low` effort, with a single hard problem deserving more thought. Raising the level just for that problem takes two edits to the conversation: `high` goes in before the user's difficult message, and `low` goes in once Claude has replied. Skipping the second edit leaves the remaining turns at `high`. These edits are per-message effort changes, a beta mechanism that does not invalidate the prompt cache. Adaptive thinking must be in use, because with the `between_tools` thinking setting the change produces a 400 error.